How do you know it's time to let clients send messages to an upgraded self-hosted Claude Managed Agents server? Start a new session and ask the agent to run a command. Keep client traffic off until that command actually runs. Once it does, turn the clients back on, and then take care of postponed work, for example swapping out secrets that were exposed. This new-session command test is the result check that closes the upgrade on both Kubernetes and Docker Compose.